The prototype for a climbing gym's front-desk assistant does one thing: Claude asks for a membership lookup, the code runs it, and the program ends. The owner wants it live next month, and the developer must list what is missing.

Three capabilities make the agent in Anthropic's "Build a tool-using agent" tutorial production-shaped rather than a single hardcoded call, and they apply here. The first is multiple tools, so a class-booking function can sit beside the membership lookup in the `tools` array. The second is parallel calls: one Claude API response can hold several `tool_use` blocks (requests to run a tool), and the code returns a `tool_result` block for each. The third is tool errors, reported back with `is_error: true` instead of crashing the program. The tutorial's Python examples build these by hand with `claude-opus-5-6`, then collapse them into the beta tool runner.